Someone who works with Claude on Amazon Bedrock and wants to read up on it needs to know which resource holds the documentation. As of March 16, 2026, the Claude Help Center's answer was a single recommendation to visit one guide. A developer or administrator searching for Bedrock-specific material about Claude should therefore open the resource called the Claude in Amazon Bedrock user guide.